An IT lead hears from a colleague at another organization about a Claude Desktop banner warning that old servers may stop working. None of his own users has reported it, so he assumes his company is exempt. His company runs Claude Desktop on third-party (3P) with the Enterprise Admin Console.

That assumption is wrong. The steps for the Claude Desktop notice "Claude may stop connecting to some older servers" apply to Claude for Government and to Claude Desktop on third-party (3P). The security change also covers 3P with the Enterprise Admin Console, but in that setup users don't see the notice. Under the change, commands such as `curl`, `git` and `ssh` that Claude runs in chats and tasks will stop connecting to servers that support only older encryption methods. He should check his HTTPS and SSH servers anyway and have them ready by January 4, 2027.